`max_tokens` and `content[0].text` both need review when a Claude Opus 5 workload that ran with thinking disabled moves to Claude Fable 5.2, where thinking is always on. The `max_tokens` limit is shared by thinking and response text, so the old value deserves another look. The positional read fails because `thinking` blocks lead the content. In Python, filter the response content by `type`:

```python
texts = [block.text for block in content if block.type == "text"]
```